Farid, a backend developer, had long seen some entries in his model menu greyed out, even though his organization offered those models. After an update, he could select them, and he asked his administrator whether something had broken.

Nothing had. In third-party (3P) deployments, which use the organization's own model provider, Claude Desktop v5.11492.0 (2026-11-12) changed the Code tab's model menu when `inferenceModels` is set. An `availableModels` list in a Claude Code settings file, managed or not, no longer greyed out models. The exception is when Claude Code's managed settings name a policy helper.

His administrator checks two things: that `inferenceModels` is set, and whether the managed settings name a policy helper. With the first set and no helper named, `availableModels` can't be relied on to grey out entries in that menu.